**Is Access Transparency an organization-wide toggle?**

*My understanding is that enabling it once covers every workspace we have, and that we can switch it back off later. We offer EFS to our customers.*

Both parts need correcting. Access Transparency, the Compliance API record of access to your data by Anthropic personnel, turns on one workspace at a time in the organization that carries your Enterprise Frontier Safeguards (EFS) customers' traffic, and once it is on for a workspace it stays on permanently. The remaining workspaces produce no records, except when Access Transparency is already on for your whole organization. These rules hold on Claude Platform, Claude Platform on AWS, and Claude Models on Google Cloud (Anthropic managed).